# Code review: features that are newer than the pinned SDK version

**Context.** The project pins version 0.28.0 of the Anthropic TypeScript SDK (anthropic-sdk-typescript), released on 2024-10-04. The pull request adds request ID logging and plans three changes to tool handling. In the snippet, `message` is an object response and `stream` is a stream.

```ts
console.log(message._request_id);
console.log(stream.request_id);
console.log(stream.response);
```

**Line 1.** The `._request_id` property was added to object responses in version 0.33.0 (2024-12-17), which is later than the pin.

**Line 2.** Streams received the `.request_id` getter in version 0.35.0 (2025-01-21). Note the spelling: the object property starts with an underscore and the stream getter does not. That release also added `.withResponse()` on streams and beta message streaming helpers.

**Line 3.** The `response` property on streams was exposed in version 0.36.0 (2025-01-23).

**Plan: use `tool_choice` and return images from tools.** The pin covers this. Version 0.21.0 (2024-05-16) added the `tool_choice` parameter, image block params inside `tool_result.content`, and streaming for `tool_use` blocks.

**Plan: disable parallel tool use.** This is also covered, since support arrived in 0.28.0 itself.

**Plan: disable tool calls.** This one is not covered. It is a different feature from disabling parallel tool use, and it was added in version 0.39.0 (2025-02-28).

**Verdict.** Changes requested. The logging lines need at least version 0.36.0, and disabling tool calls needs 0.39.0, so raising the pin to 0.39.0 or later reaches every item in the pull request.